Reusing a CA (certificate authority) is allowed under the "Your own CA" option of a Claude Enterprise MCP tunnel on two conditions: the CA is active on the tunnel, and setup hasn't refused it. It must also be one that you created for this option. Several clusters sharing a CA is the typical case. Take its `ca.crt` and `ca.key`, leave out the steps that create a CA and add it to the tunnel, and create the `tunnel-ca` Secret. Afterwards, delete your working copy of `ca.key`.